**Adding tests to a Claude Code mod**

Tests aren't a required part of a Claude Code mod, the kind of plugin built around a hooks module, but an author can include them. A file counts as a test through its name, which ends in one of two suffixes:

```text
.test.ts
.test.tsx
```

Files named this way are the ones that the `claude plugin test` command runs.